Keeping a self-hosted Claude Managed Agents token away from the Claude API takes one check by developers who have Claude Code in their toolset: which profile is the default? Terminal login through the identity provider writes an `ant` CLI profile for the self-hosted server. If that profile is the default, Claude Code can forward the token to the Claude API. A different profile therefore has to hold the default position. The profile to keep out of that position is named `cma-server`.